**Timeline: how work on the Tines platform changed with Claude**

Tines is an automation platform for security and IT workflows. This sequence follows Anthropic's case study of the company and the statements of Tines' Product lead, Stephen O'Brien.

**Before.** Security analysts depended on engineers. In O'Brien's words, they "needed to consult or collaborate with a security engineer to solve a complex data transformation."

**With Claude in the platform.** Analysts now finish such transformations instantly, according to the case study. O'Brien put the usability gain that Claude helped create at around 10–100x.

**Late June 2025.** Tines launched Agents as a tier 1 product. Built on Claude Sonnet, Agents enables workflows that are fully or partially agentic, with reasoning and tool use. An agent can deal with workflow logic dynamically as it executes, which turns a complex multi-step process into a single operation.

**A reported result for Agents.** O'Brien cited one case in which a single-step agent replaced a 120-step workflow and gave comparable results, and he equated this with a 100x improvement in time-to-value. He explained that less time goes into building workflows because the AI "can do the plumbing on the fly when running."

**Stated direction.** O'Brien said that Tines sees itself as "a core solution that enables businesses to harness the full power of AI." The goal he set out was to maximize enterprise AI adoption and to drive unparalleled return on customers' investments in AI, and he called the company's work with Anthropic essential.